**Where to send a request for cited answers**

To have Claude answer a question about a document and return the passages behind that answer, a developer sends a Messages API request to `/v1/messages`. The user message includes a `document` content block with the option switched on, as in this JSON fragment:

```json
{
  "type": "document",
  "source": {
    "type": "text",
    "media_type": "text/plain",
    "data": "The ferry leaves at noon. Tickets are sold on board."
  },
  "title": "Ferry Notice",
  "citations": { "enabled": true }
}
```

A text block holding the question goes in the same message. The capability being switched on is the Claude API's citations feature, and `/v1/messages` is the endpoint that applies to it.